Consider a service that sends Messages API requests straight to the Claude API and wants quicker generation. It cannot pick Claude Opus 5.6 for this purpose, as that model has no faster-speed listing on this platform. It can pick Claude Opus 5.5, Claude Mythos 5.2 or Claude Fable 5.2, all marked available. Claude Opus 5 is a fourth choice, in research preview, with access through an account manager. These four make up the Claude API's fast mode models for the Messages API.